`xhigh` and `max`, the two levels above `high` on the Claude Fable 5.2 effort scale, both consume a lot of tokens. Effort sets how much the model thinks and how long its turns take. On Anthropic's internal coding evaluations, `xhigh` raised scores slightly while using many more tokens. `max` goes further still: its turns are slow, and it uses many more tokens than `xhigh`. Keep `xhigh` for your hardest long-running coding and agentic work, and only where you have measured a gain.